**Q: We already have a profile with Claude Desktop's inference provider settings. New profile for the download key, or the existing one?**

Use the existing one. When a profile or policy already carries your inference provider or bootstrap keys, `remoteFileDownloads` goes into that same profile or policy. The key sets which files users can download from an SSH host or a WSL Code session.

That profile then holds more than app-behavior keys, so there's a second step: set the same value in the bootstrap response or the Enterprise Admin Console as well. A bootstrap server or console that omits the key overrides the profile's value, leaving it unset. Before any of this, update every device to Claude Desktop 5.1231.0 or later.